**The halt text**

`Not executed: an earlier action in this turn failed.` is the exact halt text of the Claude API's browser use tool (`browser_toolset_20260801`). It belongs to batch actions, meaning turns with several member calls. Your executor stops running calls at the first failure, gives the failed call a result containing your own error description, and answers each remaining call with `is_error: true` and this sentence, unchanged:

```json
{
  "type": "tool_result",
  "tool_use_id": "toolu_01FkP8rTz6uYh2mNq4LsXw7v",
  "toolset_name": "browser",
  "content": "Not executed: an earlier action in this turn failed.",
  "is_error": true
}
```